**Want reasoning first, then my extraction tool**

*To get structured data, I pin `tool_choice` to my extraction tool in every Claude API request. I'd like Claude to reason about tricky documents before it fills in the fields, but I see no thinking. Can I have both?*

The forced call is the obstacle. When `tool_choice` is set to a named tool or to `any`, the response starts with the call itself, so it can arrive without a thinking block.

Set `tool_choice` to `auto` and move the requirement into the prompt, stating when to call the tool. For example: "After reviewing the document, call the extraction tool with the fields you found." With adaptive thinking, Claude may still skip thinking on documents that it can handle directly.